When a workflow needs many tool calls and you want Claude to run them from a script in its sandboxed code execution container, the feature to use is programmatic tool calling. Requests for it go to the Messages API. Not every Claude model can do this: support covers a select set of models, and that set differs somewhat from one platform to another.